Hiring and training extra people for a sudden rise in inquiries is one staffing burden. Keeping agents on duty at every hour, which can be costly and challenging, is another. Claude eases both: it does not tire across continuous coverage, and it handles volume spikes without added headcount. These pressures signal that part of the support process could be automated with a large language model such as Claude, and Anthropic's customer support agent guide labels them 24/7 availability requirement and rapid scaling during peak periods.